**Safety Case and Transcript storage** on Claude Platform can use the same bucket selected under **Sealed Safety Data storage**, the other storage setting in Enterprise Frontier Safeguards (in beta). You can select it when you first save or later. An Amazon S3 bucket must be able to receive Safety Cases and Transcripts (readable copies of prompts and responses). For Google Cloud Storage, the Data retention page must show that setting.